A marketer closing out a campaign, assembling a weekly, monthly or quarterly channel summary for stakeholders, or needing raw numbers turned into an executive summary with next-period priorities has a dedicated tool in Anthropic's Marketing plugin. That tool produces a report covering the key metrics, how they trended, what succeeded and what missed, and a prioritized set of optimization recommendations. It is the skill named `performance-report`, published in the anthropics/knowledge-work-plugins GitHub repository.